Fixed-depth unrolling rewrites a recursive `input_schema` so that each level is written out and no `$ref` cycle remains. It makes a custom tool eligible for programmatic tool calling on the Claude API, where Claude's code calls tools through the code execution tool at version `code_execution_20260120` or later. Nesting past the chosen depth is covered in the `description` of the innermost level:

```json
{
  "type": "object",
  "properties": {
    "title": { "type": "string" },
    "subtask": {
      "type": "object",
      "description": "May hold a further subtask with the same title and subtask fields",
      "properties": { "title": { "type": "string" } }
    }
  }
}
```